Birdwatchers upload thousands of sightings each weekend, and an agent files them one by one through tools on an MCP server. Partway through a big backlog, its turn ends with `tool_use_limit_reached_error`.

In self-hosted Claude Managed Agents, one cause of this error is a fixed ceiling. The session's primary thread can produce 500 replies in a row that call tools with no answer between them from a client or a worker (the process that runs tools such as `bash`). An agent that calls only MCP tools, like this one, can reach that count. The number can't be changed.

To pick the work up again, the app sends the session a `user.message`. If the app's client sends that message automatically, the developer should also set a session budget, because otherwise the session can spend an unlimited amount.